`managed-agents-2026-04-01` is the beta header for Claude Managed Agents, and it covers GitHub access: mounting repositories in sessions and using the GitHub MCP server for pull requests. The feature has beta status on three platforms, namely the Claude API, Claude Platform on AWS, and Claude Models on Google Cloud (Anthropic managed).